Besides the Notion MCP toolset, which needs an `mcp_server_name` to identify its server, the Field monitor agent in Claude Managed Agents has one more entry in its `tools` list. That entry takes up a single line and carries no options in this template. It adds the agent toolset, whose type string ends in a numeric suffix that is part of the name, `agent_toolset_20260401`:

```yaml
  - type: agent_toolset_20260401
```